**Claude is midway through calling tools and my app needs to tell it the mode changed. Where does that message go?**

Put it in a system message after the tool results. On a Claude model with preserved thinking that accepts system messages, the order is the assistant turn with its `thinking` and `tool_use` blocks, the user message with the `tool_result`, and then your operator instruction:

```json
[
  {
    "role": "assistant",
    "content": [
      { "type": "thinking", "thinking": "", "signature": "..." },
      {
        "type": "tool_use",
        "id": "toolu_01",
        "name": "run_tests",
        "input": { "path": "tests/" }
      }
    ]
  },
  {
    "role": "user",
    "content": [
      { "type": "tool_result", "tool_use_id": "toolu_01", "content": "2 failed, 48 passed" }
    ]
  },
  {
    "role": "system",
    "content": "Plan mode is off. You can edit files."
  }
]
```

Leave the message there on later Claude API requests, since deleting or rewording it invalidates the thinking after it.